The organization pays, not the person who asked, when Claude does work inside a Slack group DM. A coworker who hands Claude a task there does not draw on their own seat for it. In that conversation Claude is acting with its own service accounts and using connections an admin set for the workspace and the organization. This billing rule belongs to Claude Tag, Anthropic's Claude agent in Slack, and it applies to group DMs that include Claude.